**Question:** Writing test cases for my hand-rolled Sign in with Claude verifier. Our app is set to ES256. If a token arrives with `alg` RS256, which Anthropic also supports, should the test expect pass or fail?

**Answer:** Fail, under normal conditions. When you verify the signature yourself, the header's `alg` has to be the **ID token signing algorithm** shown on your app's **Settings** tab in the Claude Console, and any other value is rejected. One exception deserves its own test: during an algorithm switch, which takes effect within 2 minutes, accept both ES256 and RS256, because a token might carry either. Outside a switch, only the configured algorithm passes. Signing in with Claude is a Beta Service, so these details can change.